**`beta:agents create` and `beta:sessions create`: opposite rules for prompt files**

`ant beta:agents create` and `ant beta:sessions create`, Managed Agents commands in Anthropic's `ant` CLI, load a system prompt file differently. For the agent command, use a stdin body, since `--system` sends an `@path` as written:

```sh
ant beta:agents create --name "Researcher" --model '{id: claude-sonnet-5-6}' <<'YAML'
system: "@./prompts/researcher.txt"
YAML
```

For the session command, use a flag, since `agent.system` in a stdin body sends the path as text:

```sh
--agent '{type: agent_with_overrides, id: ..., system: "@./prompt.txt"}'
```